A freelance developer working for a health food shop has already turned a PNG screenshot of a product label into a long base64 string. What she can't work out is where that string belongs in her request.

In the Claude API, an image goes into a user message as its own content block. The Claude Cookbook's vision-with-tools recipe, in Python with `claude-opus-5-5`, shows the block for a PNG file. Its `type` is `"image"`, and its `source` object has three keys: `type` set to `"base64"`, `media_type` set to `"image/png"`, and `data` holding the encoded string.

```python
image_block = {
    "type": "image",
    "source": {
        "type": "base64",
        "media_type": "image/png",
        "data": base64_string,
    },
}
```

She places `image_block` in the `content` list of a message whose `role` is `"user"`, with `base64_string` being the string she already produced.